A platform built on the Claude API can be notified when Anthropic restricts or bans one of its user profiles (the profiles that identify its end customers), and again when the restriction or ban is over. Each case has its own event type, and receiving endpoints are registered through `/v1/organizations/webhooks`. The feature is organization webhooks in the Admin API. It is in beta under the header `webhooks-2026-10-07`, and access requests go through your Anthropic account team.